Every service at Mei's company gets Google access tokens from an in-house broker, and her team wants a new Claude integration to do the same without the SDK fetching Google credentials on its own.

The `token_provider` argument of `AnthropicGoogleCloud` in the Anthropic Python SDK fits setups that already have a token-minting layer, such as a sidecar, proxy or broker, and do not want the SDK to talk to `google.auth` at all. It takes a callable that returns a GCP access token. Here `my_token_broker` is Mei's own object:

```python
from anthropic import AnthropicGoogleCloud

client = AnthropicGoogleCloud(
    project="your-gcp-project",
    location="us-central1",
    workspace_id="wrkspc_...",
    token_provider=lambda: my_token_broker.fetch(),
)
```

The provider is invoked on every request, so it can refresh internally. On `AsyncAnthropicGoogleCloud` it may be async or return an awaitable, and sync providers run off the event loop. She passes `project` because an explicit provider leaves none to resolve.